Server-side `fallbacks` has one confirmed platform, the first-party Claude API, and its status there is beta. Three platforms do not support it: Amazon Bedrock, Google Cloud Vertex AI and Microsoft Foundry. Claude Platform on AWS is unconfirmed because the docs page for the feature does not name it, and the way to handle fallbacks on that platform is the SDK middleware.